The Files API has two jobs in Claude Managed Agents. It uploads and manages files that are meant to be used as session resources, and it downloads files that the agent wrote to `/mnt/session/outputs/`. The operations are Upload, List, Get Metadata, Download and Delete. Their HTTP paths start with `/v1/files`, and the SDK exposes them under `client.beta.files`.